**I tried `page=2` to get the second batch from the Claude API cost report. Is that not how paging works there?**

Page numbers aren't what the `page` parameter expects. The legacy `GET /v1/organizations/cost_report` endpoint paginates with a cursor. Each response has a boolean `has_more`, which tells you whether further results exist, and a `next_page` string. Send that string as the `page` query parameter of your next request.

```bash
curl -G https://api.anthropic.com/v1/organizations/cost_report \
    -H 'anthropic-version: 2026-10-21' \
    -H "Authorization: Bearer $ANTHROPIC_API_KEY" \
    -d 'starting_at=2024-10-30T23:58:27.427722Z' \
    -d 'page=page_MjAyNS0wNS0xNFQwMDowMDowMFo='
```

The cursor is opaque, so copy it from the previous response as is. When `has_more` is false, `next_page` is `null` and you have reached the end.